**Writing a plugin eval case yourself**

Letting Claude draft your eval cases through `claude plugin eval init` is the recommended route for a Claude Code plugin (v2.1.269 or later). Authors who prefer to write a case by hand can start from an empty template: a placeholder `prompt.md` plus a single placeholder grader at `graders/criteria.md`, created without running anything. The `--bare` flag followed by a case name produces it. Once the placeholders are replaced, the second command below runs the case from the plugin root.

```bash
claude plugin eval init --bare first-case
claude plugin eval .
```